**Q: Every morning I open Claude Code and ask for the same review. Feels silly to do by hand. Can it just happen on a timer, and does it have to be on my laptop?**

Scheduled tasks handle this. In Claude Code, a scheduled task is triggered by a schedule that you set, and the setup amounts to picking a frequency. Recurring automation is what the feature is best for, and a daily review like yours is a typical example.

Your laptop isn't the only place it can run. With scheduled tasks, Claude runs in the CLI, in Desktop, or in the cloud, so you can choose among those three for your morning review.